**What's the 1.x equivalent of this tool runner setup? It's from our 0.x `anthropic` Python code.**

```python
runner = client.beta.messages.tool_runner(..., compaction_control={"enabled": True, "context_token_threshold": 100_000})
```

Since `compaction_control` (client-side compaction) is gone in 1.x, the call switches to server-side compaction, a beta feature:

```python
runner = client.beta.messages.tool_runner(
    ...,
    betas=["compact-2026-01-12"],
    context_management={"edits": [{"type": "compact_20260112", "trigger": {"type": "input_tokens", "value": 100_000}}]},
)
```

Your `context_token_threshold` of 100,000 carries over unchanged as the trigger's `value`. The API minimum for that value is 50,000, so an old threshold below it has to be raised to 50,000. If your own loop rebuilds `messages`, append the full `message.content`, compaction blocks included.